**An email body that arrives with no context**

A mail-reading tool that returns only the message body doesn't tell Claude who wrote it. The application's code should add that information to the same result, for instance by noting that what follows is the body of an email from an outside sender. Saying where third-party text came from is one of the recommended practices for async tools on the Claude Messages API. It lowers the risk of prompt injection, meaning planted instructions or fake results, and some risk stays.